**`rename_session()` and `tag_session()`**

`rename_session()` and `tag_session()` organize stored sessions in the Python Claude Agent SDK (`claude-agent-sdk` v0.1.51 and later). Both append a metadata entry to the session's transcript, which makes them cheap, and the most recent call wins. `rename_session()` sets a title that `list_sessions()` reports as `custom_title`, while `tag_session()` attaches a single string tag.

```python
from claude_agent_sdk import rename_session, tag_session

rename_session(session_id, "Draft title", directory=DEMO_DIR)
rename_session(session_id, "Haiku corner", directory=DEMO_DIR)
tag_session(session_id, "favorite", directory=DEMO_DIR)
```

After these calls, the session in the project directory `DEMO_DIR` is titled "Haiku corner".